**`desktopHome` with a bootstrap server**

`desktopHome`, the key that turns Unified Claude on (`standard`) or turns the **Claude** tab off (`off`) in Claude Desktop on third-party platforms (3P), belongs in the bootstrap response when a bootstrap server supplies the configuration. Once Claude Desktop gets a bootstrap response, it ignores `desktopHome` in the MDM profile. That holds even if the response leaves the key out.